**Asking Claude about expiring MSAs or termination clauses**

Someone who needs to see upcoming expirations could ask Claude "which MSAs are expiring in the next 90 days", where MSA means master service agreement. A colleague looking for a particular clause could write "show me vendor agreements with termination for convenience clauses". These two requests are the examples given for searching a contract repository in ordinary language, and they appear on the Claude marketplace page for Ironclad Contracts.